# Porting an event handler from Python to Java, PHP, C# or Go

Claude Managed Agents (beta, header `managed-agents-2026-04-01`) gives each agent in a multiagent session its own session thread. A handler that reads the primary thread, which is the session-level stream at `/v1/sessions/{session_id}/events/stream`, needs three checks when it moves to another SDK language.

**1. Rename the fields.** Casing differs by language.

| API name | Java | PHP | C# and Go |
| --- | --- | --- | --- |
| `session_thread_id` | `sessionThreadId` | `sessionThreadID` | `SessionThreadID` |
| `agent_name` | `agentName` | `agentName` | `AgentName` |
| `stop_reason` | `stopReason` | `stopReason` | `StopReason` |

Java and PHP agree on the last two rows but differ in the first, `Id` against `ID`.

**2. Keep all six branches.** Thread activity reaches the primary stream as four lifecycle events (`session.thread_created`, `session.thread_status_running`, `session.thread_status_idle`, `session.thread_status_terminated`) and two message events (`agent.thread_message_received`, `agent.thread_message_sent`). Confirm that each renamed field is read in the right branch. The created event introduces a thread with its ID and agent name. The running event says that the thread started activity. The idle event says that the agent awaits input, and its stop reason explains why the agent stopped. A Go handler therefore reads `StopReason` in the idle branch, and `SessionThreadID` with `AgentName` in the created branch.

**3. Preserve the advisor comparison.** An advisor consultation, in which the session obtains advice through an advisor thread, has no event types of its own. It emits the ordinary thread events under the reserved name `anthropic.advisor`. Compare that string against the agent name on lifecycle events, and against `from_agent_name` on the event that delivers the advice. That second field is `fromAgentName` in Java and PHP, and `FromAgentName` in C# and Go.